A head of product at a software company is shopping for somewhere to host developer docs, and she wants to know how one vendor on her shortlist actually puts AI to work. The vendor is Mintlify, a developer documentation platform whose customers include Coinbase, HubSpot and Perplexity. Anthropic's Mintlify case study describes three uses of Claude there. The first faces Mintlify's customers: an AI documentation assistant that answers questions on their documentation sites. The second is an automated agent that keeps those customers' docs synchronized with changes in their code. The third is internal: Mintlify's own engineers use Claude Code for their daily development. Two of the three uses would therefore touch her company's docs directly, while the third concerns how quickly Mintlify builds its own features.